The BSD 2-Clause License ends with a disclaimer, reproduced in the third-party notices of the anthropics/skills repository. It says the copyright holders and contributors provide the software "as is", and it disclaims any express or implied warranties, including merchantability and fitness for a particular purpose. It further states that they are not liable for direct, indirect, incidental, special, exemplary or consequential damages arising from use of the software, even if advised of the possibility of such damage.